The inventory-planner skill in Anthropic's Small Business plugin drafts one purchase order (PO) per vendor. The standard contents are:

- PO number
- Date, and a requested delivery date based on lead time
- Ship-to and bill-to
- Line items: SKU, description, quantity, pack or unit of measure, unit price, extended price
- Subtotal, expected freight and total
- The owner's terms, payment method and contact

These contents are listed in the skill's reference file `po_drafting.md`.